Getting a DMCA notice to a service provider remains the user's job when the draft comes from Anthropic's claude-for-legal repository. The user sends it through the provider's designated channel and chooses the intake form. Claude is told to note which intake path is expected and to go no further, with no form selection and no automatic submission. These limits are among the things that the ip-legal plugin's takedown skill, invoked as `/ip-legal:takedown`, says it does not do, since it is a drafting-only skill.